In Anthropic's Clinical Trial Forecast skill, "clinical_trials MCP" or "clinical_trials connector" in a prompt resolves in order to an allowed registry connector (its tool names may differ), then the registry's API v2 through `web_fetch` if allowed, then the run's records, whether from its files or built from web search. "pubmed MCP" or "pubmed connector" resolves to an allowed literature connector, then `web_search` or `web_fetch` of PubMed and journal pages if allowed, then the attached documents.